`actor` in an Inference hooks frame is a union whose variants are told apart by `type`. Anthropic currently sends only one kind, `"user"`, to the AI security server that returns verdicts for a Claude Enterprise organization. New `actor.type` values can appear later and the server has to tolerate them; such a kind promises nothing beyond the presence of `type`. Labels work the same way: when a label's type is unrecognized, `type` is the only field sure to exist.